Marisol works long shifts as a nurse and often gets home to an empty refrigerator. She already uses Claude and wonders whether there is something she can add to it for getting food brought to her door the same day.

The Claude marketplace lists a plugin for this purpose, called Shipt. Its page is at claude.com/marketplace/plugins/shipt, and the listing describes Shipt in one line: "Groceries and more, delivered same-day from your favorite local stores." That description matches what Marisol wants, which is delivery on the day she orders, from stores local to her.

To get the plugin, she goes to the Shipt listing and uses its "Add to Claude" button, which opens in a new tab. According to the listing, Shipt then helps users through Claude with finding retailers, browsing products, building a cart and continuing to checkout.